**When a hook wants confirmation but Claude Code has no way to prompt**

A PreModelSwitch hook in Claude Code can respond to a model change with `ask`, which calls for a confirmation prompt. A control request can't display that prompt, so when the hook answers `ask` and gives no reason, the change is blocked and the current model stays. Either repeat the switch in an interactive session or alter what the hook decides for this model. Running `/model` inside a `-p` run hits the same condition and adds `(run /model interactively to confirm)` after the reason. For a control request, the reason reads `confirmation required, and this session cannot ask`.